Lena maintains a university's tool for live public lectures held as Zoom webinars. Her code looks for an identifier named after webinars in each incoming notification and keeps finding nothing.

The field has a meeting name. In the partner-built Zoom plugin (anthropics/knowledge-work-plugins), the RTMS webhooks reference states that Zoom Webinars use the start event `webinar.rtms_started`, the stop event `webinar.rtms_stopped` and a General App, and that the payload ID is `meeting_uuid`, not `webinar_uuid`. The start event, sent when the webinar's RTMS stream is ready, carries it:

```json
{
  "event": "webinar.rtms_started",
  "payload": {
    "account_id": "account_id",
    "object": {
      "meeting_id": "meeting_id",
      "meeting_uuid": "meeting_uuid",
      "host_id": "host_user_id",
      "rtms_stream_id": "stream_id",
      "server_urls": "wss://rtms-sjc1.zoom.us/...",
      "signature": "auth_signature"
    }
  }
}
```

Lena fixes the bug by reading `meeting_uuid`; the signature and connection flow match meetings.